Membership agreements from forty coworking sites come up for renewal in the same month, and the operator's TypeScript service has a half-built queue for reading them side by side. The queue can go. A Claude Managed Agents agent (beta) with dynamic workflows writes its own program for running many agents in phases, and the server carries it out as a background workflow run. In the TypeScript SDK, the switch is the `multiagent` field, passed alongside `name`, `model`, `system` and `tools`:

```typescript
const agent = await client.beta.agents.create({
  name: "Contract Reviewer",
  model: "claude-opus-5-6",
  system: "You review contracts. When you're asked to review more than a few contracts, start a workflow run that reads them in parallel and combines the findings. Review one or two contracts yourself, without a run.",
  tools: [{
    type: "agent_toolset_20260401",
    default_config: { permission_policy: { type: "auto" } },
    configs: [{ name: "web_fetch", enabled: false }, { name: "web_search", enabled: false }],
  }],
  multiagent: { type: "multiagent_20261001", workflows: { type: "enabled" } },
});
```

The `tools` entry uses the `auto` permission policy and turns off web fetch and web search. If the installed SDK lacks `BetaManagedAgentsMultiagent20261001Params`, upgrade it instead of casting the block. The `multiagent_20261001` type isn't accepted on Amazon Bedrock.